The Claude Academy connector's listing in the claude.com marketplace makes two statements about searches of Anthropic's free learning site. It says server logs never record search text or who the user is. It also discloses a condition: where search ranks by meaning, one of Anthropic's service providers also processes the search words.